**We have a lot of Claude API keys with different lifetimes. Will we be warned before they expire, or can I check that from a script?**

Both routes exist. Anthropic sends an email ahead of expiry when a key lasts at least 3 days, and that message goes to the person who created the key. Keys made with the 3-hour or 1-day preset fall below that threshold.

For your own tracking, the API keys table in the Claude Console lists every key's expiration. A script can use the Admin API, which returns each key's `expires_at` field from List API Keys and from Retrieve API Key. Check those values to rotate keys ahead of time, since an expired key can't be turned back on.